**Q: The smoke test in the Cookbook's latency multi-agent notebook only tries the "time matters" mode. How do I check the budget one?**

Swap one line. The smoke test in the Claude Cookbook Python notebook "Multi-agent teams under latency pressure and budgets" (September 18, 2026) runs the pressure arm, which shows agents a clock and adds a time-matters sentence:

```python
result = await run_team(QUESTION, latency_pressure=True)
```

For the budget arm, where the clock line carries a 60-second budget and no sentence is added, use this instead:

```python
result = await run_team(QUESTION, latency_budget_seconds=60)
```

Replace the call rather than combining the arguments, because passing both raises a `ValueError`. The notebook defaults to `claude-fable-5-1`, and the approach has not been fully tested on Claude Opus 5 and earlier models.